A researcher, Kwame, wants his laptop session to ask a session on his GPU workstation a question about a training script and get the answer back in the same terminal. His habit so far has been walking over to the workstation to read the result.

Claude Code's cross-session messaging can make the round trip, as long as he does things in the right order. He must connect his own laptop session to Remote Control before Claude sends the message. Otherwise the message is one-way: the receiving Claude gets the sender's name but no reply address, so it can't answer.

Starting a conversation with a session on another of his machines requires Claude Code v2.1.225 or later. This applies to his own machines. A cloud session can't answer a message from another machine with `SendMessage` even when a reply address is attached.